**Changed one model string, now every call is HTTP 400**

*Swapped in `claude-fable-5-2` and the Messages API rejects my requests. Where do I look first?*

Check the request body for these settings. Each one returns a 400 error on both `claude-fable-5-2` and `claude-mythos-5-2`:

- `thinking: {type: "disabled"}`
- manual extended thinking, written as `thinking: {type: "enabled", budget_tokens: N}`
- a prefilled assistant message, meaning that you wrote the start of Claude's reply yourself
- a forced tool call, either `{type: "any"}` or `{type: "tool", name: "..."}` as the tool choice

The sampling parameters are the other suspect. Certain values of `temperature`, `top_p`, and `top_k` also produce a 400 error, so leave all three out of requests to Claude Fable 5.2 and Claude Mythos 5.2.